For a filter dropdown offering "checked by machine", "checked by a person" and "for information", a developer at an e-book marketplace hunts for a type field on each security control and comes up empty.

No such field exists in the Compliance API's Security posture response. The kind has to be inferred, mostly from `status`: for instance, `matches_profile` is automatic, `attested_completed` is manual, and `descriptive` is information-only. The ambiguous values need special handling, as in this Python fragment where `c` is one entry of `controls`:

```python
if c["status"] == "failed":
    kind = "manual" if c["current_value"] is None else "automatic"
elif c["status"] in ("not_applicable", "not_evaluated"):
    kind = "unknown"
```

`failed` occurs on automatic and manual controls alike, and a `null` `current_value` marks the manual ones. `not_applicable` and `not_evaluated` can appear on any kind, so the status alone cannot place them in the dropdown.